Two engineers at a furniture-assembly service disagree about a co-browsing rollout. One wants the agent screen that Zoom hosts, and the other wants to build a custom one. Both want working samples before choosing.

The `zoom-cobrowse-sdk` skill in the partner-built Zoom plugin (anthropics/knowledge-work-plugins) has examples for each side of a Zoom Cobrowse SDK session. The file `examples/customer-integration.md` covers the customer side by CDN or npm, and `examples/agent-integration.md` covers the agent side by iframe or npm.

The choice carries a condition. The skill pairs CDN distribution, meant for most use cases, with a Zoom-hosted iframe and an automatic PIN. It pairs npm with a custom agent UI and full control, and says npm integration must use BYOP (Bring Your Own PIN) mode. The custom screen therefore means adopting BYOP as well.